**Q: We're building an inventory table of our Claude Tag credentials. What columns can we fill from the list call?**

The sample response for the Claude API's beta List Bundle Credentials endpoint shows eleven fields on a credential: `id`, `allowed_hosts`, `auth`, `bundle_id`, `created_at`, `display_name`, `last_used_at`, `path_prefixes`, `read_only`, `type` and `updated_at`. In that sample, `allowed_hosts` and `path_prefixes` are arrays of strings, `auth` is a nested object, and `read_only` is a boolean. `display_name` holds a readable label, "Internal billing API", while `created_at` and `updated_at` are timestamps such as `2026-12-09T18:00:00Z`. You won't have a column for the secret, because the endpoint doesn't return one.